Rafael denied Claude Code reads of the project's `.env` files and `./secrets` folder, then wondered about the SSH keys and cloud credentials in each developer's home directory. His concern is valid. By default the sandbox keeps sandboxed commands away from paths in `Read` deny rules, but those rules named only project files, and a sandboxed command can otherwise read most of the machine, `~/.ssh` and `~/.aws/credentials` included.

The `sandbox.credentials` block in Claude Code managed settings covers them:

```json
{
  "sandbox": {
    "enabled": true,
    "credentials": {
      "files": [
        { "path": "~/.ssh", "mode": "deny" },
        { "path": "~/.aws/credentials", "mode": "deny" }
      ],
      "envVars": [ { "name": "GITHUB_TOKEN", "mode": "deny" } ]
    }
  }
}
```

The `files` entries deny those reads. The `envVars` entry strips `GITHUB_TOKEN` from the environment that sandboxed commands receive.